Two background summary updates never run together in the Claude Cookbook's Python instant compaction recipe: when an update thread still reports `is_alive()`, the new request is skipped. When no update is running, the worker `_background_memory_update` receives a snapshot made with `self.messages.copy()`, that snapshot's length and the token count at that moment. It runs on a `threading.Thread` with `daemon=True`, so background work does not prevent the program from exiting. The gatekeeper for all this in `InstantCompactingChatSession` is `_trigger_background_update`.

```python
if self._update_thread is not None and self._update_thread.is_alive():
    return  # an update is already running
```